Noor joined a greenhouse-automation company last week with developer access. A teammate tells her that the link to the irrigation tool server already exists, but she can't find it when choosing servers for her agent. After some clicking around it appears, yet she can't edit it.

The link is an MCP tunnel, and two Claude Console rules explain what she saw. Tunnels are created in a workspace, a division of the organization for one project, environment or team. The Console's **MCP tunnels** list and the MCP server picker for Claude Managed Agents show tunnels in the current workspace only. Noor began in a different workspace. On pages that belong to a workspace, the workspace picker in the sidebar switches between them.

Editing depends on the organization role. Managing tunnels in the Console requires the admin organization role. Organization developers can view tunnels there but not change them, so Noor has to ask an admin.